**We use Claude Platform on AWS. I figured I'd list our Message Batches by hitting api.anthropic.com with a bearer key. Is that the right request?**

The AWS request has a different host and different authentication. On Claude Platform on AWS, you call List Message Batches (`GET /v1/messages/batches`) at a regional `aws-external-anthropic` host, sign the request with AWS SigV4 using your AWS credentials, and send the workspace ID in the `anthropic-workspace-id` header:

```bash
curl https://aws-external-anthropic.$AWS_REGION.api.aws/v1/messages/batches \
    -H 'anthropic-version: 2026-10-21' \
    --aws-sigv4 "aws:amz:$AWS_REGION:aws-external-anthropic" \
    --user "$AWS_ACCESS_KEY_ID:$AWS_SECRET_ACCESS_KEY" \
    -H "x-amz-security-token: $AWS_SESSION_TOKEN" \
    -H "anthropic-workspace-id: $ANTHROPIC_AWS_WORKSPACE_ID"
```

The region appears twice, in the hostname and in the `--aws-sigv4` value. The session token travels in the `x-amz-security-token` header.